**How does a /build-dashboard metric card show whether a change is good or bad?**

It colors the change figure through a class. Anthropic's `/build-dashboard` skill in the Data Analyst plugin defines three status colors: `--positive: #28a745`, `--negative: #dc3545` and `--neutral: #6c757d`. On a KPI card (one of the headline-number tiles at the top of the dashboard), the change figure has the class `.kpi-change`, and adding `positive` or `negative` to it selects the matching color.

```css
.kpi-change.positive { color: var(--positive); }
.kpi-change.negative { color: var(--negative); }
```

The neutral status color has the same hex value as `--text-secondary`, #6c757d, but the KPI card rules include classes only for the positive and negative cases.